A family law practitioner has just added the Legal Builder Hub plugin to Claude and has no community skills installed yet. He does not know which ones suit his work and would prefer a recommendation to guessing.

The place to begin is the cold-start-interview skill. It is a practice-profile interview: it asks what kind of lawyer he is, then recommends and installs a starter pack of community legal skills. The skill's description says of itself, "This IS the cold start for the whole ecosystem". A cold start here means beginning from nothing, which is his position. By answering the interview's questions about his practice, he gets a first set of skills recommended and installed for him.